A board-game publisher's rules assistant should stop resending rulebook excerpts it has already consulted. The developer picks automatic clearing for this, then updates the team wiki, where each Claude Platform feature in use gets a row with its status, retention eligibility and timing.

For context editing, the row reads as follows. Status is beta, enabled with the header `context-management-2025-06-27`. The feature is eligible for zero data retention (ZDR), with the caveat that restrictions apply to Covered Models, so the entry needs that qualifier and not a bare "yes". As for timing, context edits are applied in real time. That holds for tool use clearing (`clear_tool_uses_20250919`), which handles the rulebook excerpts, and for thinking clearing (`clear_thinking_20251015`). The API makes these edits before the prompt reaches Claude, while the application keeps the unmodified history.